**Dictation and cloud sessions in VS Code with nonessential traffic disabled**

*Q: Voice dictation is unavailable in Claude Code in VS Code, and a cloud session got refused too. I do have `CLAUDE_CODE_DISABLE_NONESSENTIAL_TRAFFIC` set. Related?*

Both match changes tied to that variable. In VS Code, Claude Code 2.1.336 (December 3, 2026) made voice dictation unavailable while `CLAUDE_CODE_DISABLE_NONESSENTIAL_TRAFFIC` is set. The same release changed cloud sessions so that, with the variable set, they can be refused once a chat has started. "Can be refused" means it's possible, not that it happens on every attempt. When a cloud session is refused this way, open it on claude.ai/code. Dictation in VS Code remains unavailable for as long as the variable stays set.